**Q: Can I stop the ip-legal cold-start interview midway? What gets saved?**

You can. Say "pause", "stop" or "let me come back to this". The cold-start-interview skill of the ip-legal plugin, in Anthropic's claude-for-legal repository, then has Claude write a partial configuration to this path:

```
~/.claude/plugins/config/claude-for-legal/ip-legal/CLAUDE.md
```

A comment at the top of the file records where you stopped:

```
<!-- SETUP PAUSED AT: [section name] — run /ip-legal:cold-start-interview to resume -->
```

Fields you haven't answered yet are marked `[PENDING]`. That marker is distinct from `[PLACEHOLDER]`, so the two should not be read as the same thing. The skill tells Claude to explain this pause option up front, including that running `/ip-legal:cold-start-interview` again later resumes the interview.